**Q: I came across something called Aiera while browsing the Claude marketplace. What does it actually do?**

Aiera is a plugin listed in the Claude marketplace that gives access to Aiera's financial data APIs. According to its listing, that data includes live events, filings, company publications "and much more." The access comes through a set of named tools. For example, `find_events` and `get_upcoming_events` belong to the events area, `find_filings` and `get_filing` to the filings area, and `find_company_docs` and `get_company_doc` to company documents. The listing also carries a caution from Anthropic to use plugins only from developers you trust.